**CARTO Workflows published as tools**

CARTO Workflows can be published as tools by teams that use the CARTO MCP Server, CARTO's Model Context Protocol server for Claude. CARTO's listing in the Claude marketplace explains the effect: publishing a Workflow this way allows Claude to run data preparation and analysis processes. The processes in question are defined around the team's own data and business logic.